**Practice problems: Claude Enterprise spend limits with the Python SDK**

Assume a Claude Enterprise organization, `client = anthropic.Anthropic()`, and an Enterprise Admin API key holding `read:spend_limits` and `write:spend_limits`. The methods sit under `client.beta`.

**Problem 1.** Give `user_01AbCdEfGh` a monthly cap of 500,000 minor units.

```python
spend_limit = client.beta.organization.spend_limits.set(
    scope={"type": "user", "user_id": "user_01AbCdEfGh"},
    amount="500000",
    period="monthly",
)
```

The amount is a string in minor units such as cents, and `period` is one string, not a list. The returned object has `id` and `amount`.

**Problem 2.** A member has a pending increase request, `slir_01AbCdEfGhIjKlMnOpQrSt`. Grant a cap of `"75000"` and leave nothing in the queue.

```python
increase_request = client.beta.organization.spend_limits.increase_requests.approve(
    "slir_01AbCdEfGhIjKlMnOpQrSt", amount="75000"
)
```

Approval, `POST /v1/organizations/spend_limit_increase_requests/{id}/approve`, resolves the request and writes the per-user override together. A direct `POST /v1/organizations/spend_limits` would leave the request pending.

**Problem 3.** Print each member's cap so that uncapped members are readable.

```python
for effective_limit in client.beta.organization.spend_limits.effective.list(
    user_ids=["user_01AbCdEfGh", "user_01JkLmNoPq"], limit=100
):
    scope = effective_limit.scope
    if scope.type == "user":
        print(scope.user_id, effective_limit.amount or "unlimited")
```

Test `scope.type` before touching `scope.user_id`. The fallback text covers a null `amount`, which means no cap.

**Problem 4.** An incident responder has a raised cap but also needs broader access. What should already exist?

An incident-responders group, created before any incident, whose custom role grants that access. Add the responder for the incident's duration, and remove them when it closes.